**Q: Swapped Haiku 4.5 for `claude-haiku-5-5`, changed nothing else, and now I get 400s. I thought new versions were drop-in?**

This one isn't always: requests built for Claude Haiku 4.5 can fail on Claude Haiku 5.5. Search your request code for these, each of which can return a 400 error on the newer model:

- `budget_tokens`, used for manual extended thinking
- the sampling parameters `temperature`, `top_p`, and `top_k`
- assistant message prefill

If the failure only shows up partway through a conversation, look at how you replay history. On Claude Haiku 5.5, sending thinking blocks back after you've changed `system`, `tools`, or earlier turns can also trigger a 400. Adaptive thinking is on by default for this model, so your history may contain thinking blocks you never requested.